**Reference card: where streaming thinking summaries runs**

A thinking summary is a summary of Claude's reasoning that an application streams ahead of the answer by setting `display` to `"summarized"` in the `thinking` parameter. The feature's status is stable. It is eligible for zero data retention (ZDR), although restrictions apply to Covered Models.

*Platforms.* All seven of these list the feature as stable:

1. Claude API
2. Amazon Bedrock
3. Amazon Bedrock (bedrock-runtime)
4. Claude Platform on AWS
5. Claude Models on Google Cloud (Anthropic managed)
6. Claude Models on Google Cloud (Google managed)
7. Microsoft Foundry

*Models.* Twenty model IDs across five families support it.

| Family | Supported model IDs |
|---|---|
| Fable | `claude-fable-5-2`, `claude-fable-5-1`, `claude-fable-5` |
| Mythos | `claude-mythos-5-2`, `claude-mythos-5-1`, `claude-mythos-5`, `claude-mythos-preview` |
| Opus | `claude-opus-5-6`, `claude-opus-5-5`, `claude-opus-5`, `claude-opus-4-8`, `claude-opus-4-7`, `claude-opus-4-6`, `claude-opus-4-5-20251101` |
| Sonnet | `claude-sonnet-5-6`, `claude-sonnet-5-5`, `claude-sonnet-5`, `claude-sonnet-4-6` |
| Haiku | `claude-haiku-5-5`, `claude-haiku-4-5-20251001` |

Two of the IDs end in a date: `claude-opus-4-5-20251101` and `claude-haiku-4-5-20251001`. Opus has the longest list with seven entries, Mythos and Sonnet have four each, Fable has three, and Haiku has two. The only Sonnet 4 entry is `claude-sonnet-4-6`, and the only entry with "preview" in its name is `claude-mythos-preview`.